**Citations in Claude**

Citations is a Claude feature for applications that send Claude documents and ask questions about them, such as applications built with Claude on Google Cloud's Vertex AI. It lets the application show users exactly where in those developer-provided documents Claude found its information. Because the origin of an answer becomes visible, citations build trust and transparency into an AI application.